**Do I have to run paid test calls to learn how well prompt caching works in our Claude app? The budget for experiments is basically nil.**

Probably not. See whether the application already writes `response.usage` to its logs for each request. If it does, pull a representative day of those records. At zero API cost, they turn three guesses into measurements: the prompt-cache hit rate (how often requests read from the cache), the split between input and output tokens, and the tokens spent on thinking. Where responses include `usage.output_tokens_details.thinking_tokens`, that field meters the thinking part directly. Do this check before ranking savings ideas on estimates, since having the logs also determines how precisely those savings can be quoted.